**Q: Why do my Anthropic SDK spans for `anthropic.sessions.events.stream` never show `OK`? The events arrive fine, so I'm confused about how streams get a status.**

That behavior is expected. `anthropic.sessions.events.stream` is a stream that never completes, so its Anthropic SDK OpenTelemetry span has an unset status, or `ERROR` if the stream fails.

A stream's span ends when the stream ends, and the status depends on how that happens:

- If the application closes the stream before the Claude API does, the span's status is unset.
- If the Claude API closes the stream without a failure, the API span (the span that the Claude API emits) is `OK`.

On these spans, an unset status means that the step stopped without completing or failing. `ERROR` is the status that marks a failed stream.